Multi-step investigations that demand policy adherence and sustained reasoning across multiple tools were singled out as the kind of complex, agentic workflow on which Claude "consistently performed best." That assessment comes from a security startup that runs Claude Opus and Haiku models in production to investigate and fix vulnerabilities. It was given by Anirudh Ravula, Cogent's Head of AI, in the claude.com case study of the company.